A Go service for an equity-research portal needs a stable key to store against each graded modeling job. Its developer generates random labels and then can't match them to the review events that come back.

Claude Managed Agents (beta, header `managed-agents-2026-04-01`) provides that key. A client initiates an outcome, a target result that a grader evaluates against a rubric, by sending this event to the session:

```json
{
  "type": "user.define_outcome",
  "description": "Build a DCF model for Costco in .xlsx",
  "rubric": { "type": "file", "file_id": "file_01..." },
  "max_iterations": 5
}
```

The event is echoed back on receipt with two additions: a `processed_at` timestamp and an `outcome_id`. Go and C# expose them as `ProcessedAt` and `OutcomeID`, Java as `processedAt` and `outcomeId`, and PHP as `processedAt` and `outcomeID`. Store that ID, because the `span.outcome_evaluation_*` events carry `outcome_id` too.